**Q: My MCP client checks for error `-32002` to detect a missing resource. That's still the right code, isn't it?**

Not under the 2026-07-28 revision of the Model Context Protocol (MCP) specification. That revision changed the resource-not-found error code from `-32002` to `-32602`, the JSON-RPC Invalid Params code. The stated reason was alignment with the JSON-RPC specification, and the change came from SEP-2164. A client that targets 2026-07-28 should look for `-32602` when a requested resource does not exist, and a server implementing that revision should return `-32602` in place of the old `-32002`.